**Data retention page: adding buckets and keys for EFS**

The Data retention page in the Claude Console (https://platform.claude.com/data-controls/retention) is where an organization adds the bucket and key for Enterprise Frontier Safeguards (EFS), a Claude Platform beta. Select **Organization** at the top of the page to add them. A customer-managed key takes two steps in a fixed order. First, create the key in your own key management service. Second, register it with Anthropic under **Encryption keys**.